When only one version of a Plugin is needed and the full list is not, the beta organization Plugins API on the Claude platform offers a `GET` route ending in `/{version}`. That route serves two cases: fetching a version whose ID is known, and fetching whichever version of the Plugin is newest. Its name is Get Plugin Version.

```
GET /v1/organizations/plugins/{plugin_id}/versions/{version}
```